Kindora's individual donor engagement feature was piloted in March with Outdoorithm Collective, the nonprofit co-founded by Kindora co-founder Justin Steele. It extended the platform beyond grant prospecting to individual givers. The tool assessed whom in the founders' network to target, and Claude generated the campaign outreach. According to Anthropic's case study, the pilot raised $101,000 in a single month.